`allowedChannelPlugins` is the allowlist of channel plugins in Claude Code managed settings, the organization-wide policy deployed to developer machines. If its value is invalid, Claude Code v2.1.267 or later enforces an empty allowlist until the value is fixed, so no channel plugin passed to `--channels` is admitted. When only an individual entry is invalid, Claude Code strips that entry and enforces the rest. Versions earlier than v2.1.267 drop the whole key when its value or any entry is invalid.